**Filters and dimensions in the Get Cost By Dimension endpoint**

The Claude API's Get Cost By Dimension endpoint, `GET /v1/organizations/analytics/cost`, reports an organization's cost in USD over a date range. It is in beta, so requests send `analytics-usage-cost-2026-08-24` in the `anthropic-beta` header. It needs an API key with the `read:analytics` scope or an Admin API key, and organizations with HIPAA readiness enabled receive a 400 error.

Two kinds of query parameter shape the report. A filter decides which usage is counted. A `group_by[]` dimension splits the counted usage into rows. Most filters have a singular dimension as a partner, and each filter below holds up to 100 items.

| Filter | What it accepts | Dimension |
|---|---|---|
| `models[]` | Models to include; all models by default | `model` |
| `speeds[]` | `fast`, `standard` (inference mode) | `speed` |
| `service_tiers[]` | `batch`, `flex`, `flex_discount`, `priority`, `priority_on_demand`, `standard` | `service_tier` |
| `inference_geos[]` | `global`, `us`, `not_available` | `inference_geo` |
| `workspace_ids[]` | Tagged workspace IDs, `wrkspc_...` | `workspace_id` |
| `user_profile_ids[]` | Tagged user profile IDs, `uprof_...` | `user_profile_id` |
| `session_ids[]` | Tagged Claude Managed Agents session IDs, `sesn_...` | `session_id` |
| `slack_channel_ids[]` | Slack channels the usage originated from | `slack_channel_id` |

Two values deserve attention. The word `standard` appears under both speed and service tier, and these are separate parameters: one selects an inference mode, the other a tier. The region value `not_available` names no place; it matches rows where the inference region is unset.

A filter and a dimension need not be partners in a given request. Filtering with `speeds[]=fast` while sending `group_by[]=workspace_id` yields the cost of fast-mode inference, one row per workspace that has such cost.